**Four misconceptions about how language models read text**

These corrections apply to large language models (LLMs) in general and help in reasoning about Claude. Two terms matter: a token is a chunk of text with a numerical ID, and an embedding is the multi-dimensional score that a model assigns to a token.

**"The model sees my words letter by letter."**
It receives one ID for each chunk of text. This is the reason most LLMs were once unable to count the r's in "strawberry": the letters were not delivered individually.

**"Equal length means equal cost."**
Length in characters does not settle the number of tokens. Put a 100-character sentence beside a 100-character URL, and the URL uses more tokens.

**"An embedding is a handful of scores, and every model has the same number."**
Teaching examples often use two or three dimensions, but LLM embeddings run to thousands. The exact figure varies from model to model. A size of 4,096 is common in open-weight models and should not be assumed for any particular model.

```
3 dimensions       "cat" = [ 8.0,  3.5,  1.0 ]                   cute, big, dangerous
4,096 dimensions   "cat" = [ 0.031, -0.184, 0.772, …, -0.094 ]   (no labels)
```

**"Each dimension has a name that engineers assigned."**
The second row above has no labels because real dimensions have none. They are invented or discovered by the model as it trains, and some may correspond to meanings that lack a good human word. Interpretability research includes the effort to decode them.